Researching a subject, reading up-to-date documentation, and preserving web access after a move from the hosted service are the needs that justify built-in web access on a self-hosted Claude Managed Agents server. All of them assume that the operator doesn't need queries and URLs kept under its own control, since requests go through the inference provider. Where that assumption holds, the tools to enable are `web_search` and `web_fetch`.